The Greenhouse MCP server, the official connector linking Claude to a Greenhouse recruiting workspace, has a capability area called reporting and compliance. According to its listing in the Claude marketplace, Claude can use the server to pull EEOC and demographic data, AI opt-out statuses and rejection details for reporting.